`<plugin-name>:<skill-name>` is the form of name under which Claude Code registers each skill declared in a skill-bundle plugin's marketplace entry. A skill-bundle plugin is one whose entry lists its skills directly in a `skills` array with `"strict": false`. The registered name joins the plugin's name and the skill's name with a colon, as stated in the anthropics/claude-plugins-official README.